`client.models` is where the Anthropic SDKs keep the two calls of the Claude Models API, the API that reports metadata about Claude models. `retrieve` accepts a model ID and returns that one model's record, while `list` returns every model. Python and TypeScript spell both method names identically. In this Python example, `client` is an SDK client instance:

```python
opus = client.models.retrieve("claude-opus-4-8")
print(opus.display_name)  # "Claude Opus 4.8"

for m in client.models.list():
    print(m.id)
```